Zero scripts run, says the admin counter of a crossword-construction tool, for the third day straight. Puzzle makers are still getting letter-frequency tables from Claude, so code is clearly running. The counter flatlined the day the developer swapped out an old tool setting.

That swap moved the code execution tool from the legacy `code_execution_20250522` to `code_execution_20250825`. After such a move, the Claude API stops sending the earlier Python result blocks, `code_execution_result`, and a counter matching that string never fires. It has to handle the new types: `bash_code_execution_result` for Bash commands and `text_editor_code_execution_*_result` for file operations. A Bash result arrives nested in a block like this:

```json
{"type": "bash_code_execution_tool_result", "tool_use_id": "srvtoolu_xyz789", "content": {"type": "bash_code_execution_result", "stdout": "   A  B  C\n0  1  2  3\n1  4  5  6", "stderr": "", "return_code": 0, "content": []}}
```

The same fix applies for any current tool version.